Every time a build goes red, Hana opens the log, copies the error into a chat, and clicks the retry button herself. She maintains one service on GitHub and another on Bitbucket.

Claude Code can take this over in a watch, which is Claude's ongoing work on a pull request after `/ship` or `/steward`. What Claude can do about failed checks depends on the host.

On GitHub (Claude Code v2.1.333 or later), Claude reads GitHub Actions logs and re-runs failed jobs.

On GitLab, Bitbucket, and Azure DevOps (v2.1.348 or later), Claude reads logs only from GitLab CI/CD, Bitbucket Pipelines, and Azure Pipelines. It can re-run some GitLab jobs and Azure builds.

For Hana's Bitbucket service, Claude reads the logs if the builds run in Bitbucket Pipelines. A watch belongs only where she trusts everyone who can merge to the base branch or push to her branch.